Prebuilt workers are the components that drive a `self_hosted` environment in Claude Managed Agents (beta). Four kinds of detail are associated with them: CLI flags for the `ant beta:worker` command, environment variables, filesystem paths, and SDK helper options. A developer working with such an environment meets these workers through both the CLI and the SDK helpers.